One telemetry destination on Claude Platform on AWS can export telemetry from every workspace in the organization, in every region, so permission to create or update one belongs only with principals trusted with all of it. Under `/v1/organizations/telemetry_destinations`, those IAM actions are `CreateAccountTelemetryDestination` (`POST`) and `UpdateAccountTelemetryDestination` (`POST /{id}`). Reading uses `ListAccountTelemetryDestinations` (`GET`) and `GetAccountTelemetryDestination` (`GET /{id}`), removal uses `DeleteAccountTelemetryDestination` (`DELETE /{id}`), and testing uses `TestAccountTelemetryDestination` (`POST /{id}/test`). Policies need `Resource: "*"` for all six, which CloudTrail logs as Management events.